Five is the default maximum number of matches that a single search of a tool catalog brings back in the Claude API. That number is adjustable for each search: Claude can ask for as few as 1 result or as many as 10,000, using a whole number. It does so by putting `limit` in the input that it sends to the tool search tool, the server-side tool that discovers tools and loads them on demand.